**Claude Code on a very large monorepo: where to launch**

Claude Code works on a very large monorepo, according to Anthropic's article "The path to an AI-native SDLC" (December 17, 2026), although a larger repo needs more careful setup. The article recommends beginning with one package or subsystem. Claude should be launched from that directory, so that it loads two files: the `CLAUDE.md` local to that directory and the shared file at the root of the repo.